FastMCP 3.x, published as `fastmcp` on PyPI, is the Python framework that the `build-mcp-server` skill in the mcp-server-dev plugin recommends for Model Context Protocol servers. The skill describes it as decorator-based with very low boilerplate, and tells Claude to suggest it when the user prefers Python or is wrapping a Python library. It also warns against a mix-up: this is jlowin's package, not the frozen FastMCP 1.0 bundled in the official `mcp` SDK.